**Q: Which Compliance API entry tells me that members gained or lost the ability to start new Claude Security projects? And how should I read a null there?**

Look for type `claude_security_create_projects_enabled`. It records a change to the Claude Security "Create projects" setting, which determines whether members may create Claude Security projects. You'll find it in the `updates` array of a `ClaudeOrganizationSettingsUpdated` activity returned by the Claude Compliance API's `GET /v1/compliance/activities`.

```json
{
  "type": "claude_security_create_projects_enabled",
  "current_value": null,
  "previous_value": true
}
```

Null stands for "not set". In `current_value`, as above, it means the setting is not set immediately after the change, so its default applies. In `previous_value`, it means the setting was not set beforehand and its default applied. Treat null as a third state rather than as `false`.